# Changing instructions without invalidating thinking

Say your app rewrites the `system` prompt partway through a conversation with `claude-opus-5-5`. That alters content ahead of existing thinking blocks, and the Claude API can answer "The block is bound to a different conversation." Once you've located the rewrite, remove it, since otherwise fresh conversations stay exposed to the same 400. Deliver the new information as an update at the end of the conversation. Conversations already underway should continue to receive the `system` and `tools` from their last successful request. An integration built this way is called append-only, and it is preserved thinking's lasting fix.